The Claude Agent SDK is the foundation on which the Claude Code GitHub Action (`claude-code-action`) is built. The action runs Claude Code inside a repository's GitHub Actions workflows, while the SDK serves custom automation that lives outside GitHub Actions. When the work belongs in a repository workflow, the action fits; when it runs somewhere else, the Claude Agent SDK fits.